**Which betas does a progress-reminder loop send?**

A tool-calling loop on the Claude API may both read progress updates from `thinking` blocks and append reminders as turn-scoped system messages, which last until the next user message. Anthropic's Python example of such a loop runs `claude-opus-5-6` with `max_tokens=16000`, passes `tools` and `messages`, and sets `thinking={"type": "adaptive", "display": "updates"}`. Two beta names go with every request:

```python
betas=[
    "thinking-display-updates-2026-08-18",
    "mid-conversation-system-clear-at-2026-08-21",
]
```

All of these arguments are given to the beta method `client.beta.messages.create`.